Switching on one session setting looked like a one-word change to a developer at a subtitle translation service. He set the field to `true` in his Go code, and the type did not match.

The setting is async tools in Claude Managed Agents (beta). In the Anthropic Go SDK, the `AsyncTools` field of `anthropic.BetaSessionNewParams` takes a union struct, `anthropic.BetaManagedAgentsSessionAsyncToolsParamsUnion`. Async tools are enabled by filling its `OfEnabled` variant with a pointer to an empty `anthropic.BetaManagedAgentsSessionAsyncToolsEnabledParams`. The field is passed when the session is created, next to the existing agent's ID and the environment's ID.

```go
session, err := client.Beta.Sessions.New(ctx, anthropic.BetaSessionNewParams{
    Agent: anthropic.BetaSessionNewParamsAgentUnion{
        OfString: anthropic.String(agent.ID),
    },
    EnvironmentID: environment.ID,
    AsyncTools: anthropic.BetaManagedAgentsSessionAsyncToolsParamsUnion{
        OfEnabled: &anthropic.BetaManagedAgentsSessionAsyncToolsEnabledParams{},
    },
})
if err != nil {
    panic(err)
}
```